**Q: I assume the Sonos plugin for Claude can only start playlists I've saved in Sonos, and can't touch my music services. Is that right?**

No, it reaches further than that. The Sonos listing in the Claude marketplace says the plugin plays music and radio from your connected music services, and that it can also play your Sonos favorites and Sonos playlists. Sonos playlists are therefore just one of the places it draws audio from.

The tool list reflects this range. `play_sonos_favorite` and `play_sonos_playlist` are named for favorites and Sonos playlists, while `play_radio` and `play_station` sit among the other playback tools. A lookup tool called `get_registered_music_services` is listed too. The services in question are the ones you have connected.